A clean error log on the current model does not prove that history edits are safe for Claude Sonnet 5.6. On Claude Sonnet 5.5 or Haiku 5.5, the Messages API might let a request with an edited earlier turn through. On Claude Sonnet 5, Sonnet 4.6, Sonnet 4.5, Sonnet 4 and Haiku 4.5, the test is not run at all. Sonnet 5.6 verifies the system prompt, tools and messages ahead of each returned thinking block, and by default this prefix check fails such a request with a 400 error.